Dan, a site reliability engineer, once ran a bot that posted daily reminders in old outage threads, then counted those reminders as signs of life. Nothing ever left the open list. He wants to know how Claude is kept from doing the same.

The `ONCALL.md` policy in Anthropic's On-Call Kit states the rule as "Promotions climb a ladder; demotions don't." To suggest that a stale (abandoned-looking) or closed incident is live again, Claude needs evidence newer than the verdict it would overturn. Its own earlier posts never count as activity, and neither does re-reading an unchanged status line; otherwise the sweep keeps every zombie incident alive forever.

Treating an incident as quieter may rest on older evidence. The asymmetry is deliberate: a wrong "quieter" is cheap to fix, while a wrong resurrection is the failure mode the ladder exists to prevent.